The `networking` field sets outbound network access for a cloud environment, the sandbox configuration in Claude Managed Agents (beta). An API create request that leaves the field out is given `unrestricted` mode, which means full outbound access apart from a general safety blocklist. For that reason, every API request should state the mode, as this Python SDK call does. The Claude Console behaves differently: its form for creating an environment opens with **Limited** selected and nothing else allowed.

```python
environment = client.beta.environments.create(
    name="python-dev",
    config={
        "type": "cloud",
        "networking": {"type": "limited", "allow_package_managers": True},
    },
)
```